Rules scoped to `flagged_messages:read` carry three requirements in Claude Platform's Workload Identity Federation. The target service account needs the `admin` organization role. An organization admin must create the rule in the Claude Console. Afterward, editing the rule or changing its issuer's signing keys is reserved for an organization admin. Tokens minted under such a rule can call the Safety Cases API endpoint that reads a flagged message from any workspace in the organization.